**What evidence shows that an MCP extension is ready for Stable?**

Two independent implementations have to work together, with at least one on the client side and one on the server side, and the list of known implementations has to demonstrate real use. Unless the extension lacks observable protocol behavior, a conformance scenario is needed too, held to the standard SEP-2484 applies to Standards Track SEPs. Links to the earlier Beta SEP and to where the extension lives complete the set. SEP-3392 (Extension Lifecycle, created 2026-09-25) makes all of these MUST items in the SEP that moves a Model Context Protocol extension to Stable.